**Giving Claude Code the QuickDesign skill**

To make QuickDesign available as a skill in Claude Code, the recommended route is one command, which places the skill in `~/.claude/skills/quickdesign/` so that the next Claude Code session finds it:

```bash
quickdesign init
```

Anyone who prefers to read or copy the files by hand can find them under `$(npm root -g)/@quickdesign/cli/skills/quickdesign/`. What gets installed is `SKILL.md` and reference docs for image, video, Spy Brands, Brand DNA and UGC pipelines, all shipped inside the npm package `@quickdesign/cli`.